**Q: I'm at the naming step while adding Databricks to our Claude organization. Can I just call it "Databricks" and move on?**

A more specific name will serve you better. Each Databricks server is added to Claude as a separate connector, so setting up all three leaves you with three entries: the Functions Server for Unity Catalog functions, the AI Search Server for semantic search, and the Genie Agent Server for natural language to SQL translation.

Consider a unique name for each, for example "Databricks UC", "Databricks Genie Agent", and "Databricks Search". These names are suggestions, not requirements. Distinct names make the connectors easier to tell apart, which helps because individual users connect each one themselves after the owner adds them.